**Our project's `.mcp.json` uses `headersHelper`. Running `claude -p` bypasses the folder trust requirement, and the helper inherits my credential variables, right?**

Both assumptions are wrong as of Claude Code 2.1.238. An MCP `headersHelper` in a project `.mcp.json` requires that folder's trust dialog to have been accepted, and this holds under `claude -p` too. Inline MCP servers in project or `--add-dir` agent files carry the same requirement.

As for the environment, an MCP `headersHelper` that comes from a project `.mcp.json`, a plugin or an agent file runs without inherited credential environment variables. The release also changed where other helpers execute: user, managed and claude.ai-scope helpers now run from the Claude config directory.